A cosmetics brand dropped a fragrance concept and cleared its Slack channel from Claude. The marketing developer is then asked whether Claude has forgotten the concept everywhere, and is about to say yes.

The accurate answer is narrower. Removing a channel from Claude Tag deletes the channel's memory, meaning what Claude keeps about that channel between sessions. Some related data can outlast the removal:

* Workspace notes that Claude saved from the channel
* Files on the organization's self-hosted runners
* The memory and other data of a channel shared across an Enterprise Grid

If Claude saved a workspace note about the fragrance, that note may still be there. The deleted memory can't be brought back, because removal can't be undone. Removal is available through the Claude Tag API, a beta for Claude Enterprise organizations only.